What happened in a client contact, who owes what to whom and when to follow up all have a set place in the Claude for Law School Clinics plugin. A summary of 2–4 sentences covers substance, plus tone where it matters. Action items list what the student owes the client, with a deadline, and what the client owes the student, with expected timing. A follow-up due date is added if applicable, and notes take things like language used, an observed family dynamic or client anxiety level. These fields belong to the `log.md` entry template in the `legal-clinic` plugin's `client-comms/` folder.